An insurance agent who starts an MGT small-business commercial quote in a Claude conversation can continue with it in the MGT agent portal. That handoff works because the quote is saved to the agent's MGT agency account. The plugin that creates and saves these quotes is MGT Quoting, listed in the Claude marketplace for licensed insurance professionals only.